**All our egress goes through a forward proxy. Could that explain a 401 after `registering certificate` when the MCP tunnel setup runs?**

Yes, and it's the first thing to check. For a 401 during setup of a Claude Enterprise MCP tunnel, find out whether the forward proxy removes the `anthropic-beta` header. If it does, configure the proxy to pass the header and run setup again.

When the header already gets through, the credential is at fault, so run setup with a new token. Either the setup token is no longer valid, or the stored value is another credential, such as a connect token or a Developer API key. The setup message `it has no credential` also calls for running setup with a new token.